`The block is bound to a different conversation` shows up in the logs of a language-practice app, always on the turn after a learner corrects a typo in something they sent earlier. The app overwrites the old message and resends the conversation to Claude Fable 5.2.

That text is the message of a 400 error from the Claude API's prefix check. On Claude Fable 5.2 and Claude Mythos 5.2, the check tests whether anything that comes before a thinking block has changed since the model produced that block. Its scope is the `system` prompt, the `tools`, and every earlier message.

The learner's corrected sentence is an earlier message, so overwriting it changes what precedes the later thinking blocks, and the request fails. The developer leaves the original message untouched and appends the correction to `messages` as a new one.